Priya has written a Spring service class, `WeatherService`, whose methods carry the Spring AI `@Tool` annotation, and she wants an AI client to be able to call them. What she still needs is the piece that hands those methods to her Model Context Protocol (MCP) server. In the Spring AI Java weather server, which uses MCP protocol version 2025-11-25, that piece is a bean in the boot application class:

```java
@SpringBootApplication
public class McpServerApplication {

	public static void main(String[] args) {
		SpringApplication.run(McpServerApplication.class, args);
	}

	@Bean
	public ToolCallbackProvider weatherTools(WeatherService weatherService) {
		return MethodToolCallbackProvider.builder().toolObjects(weatherService).build();
	}
}
```

`MethodToolCallbackProvider` takes the service object and turns each `@Tool` method into an actionable callback that the MCP server uses. Clients that support 2025-11-25 can connect to this server, while clients supporting only 2026-07-28 cannot.